The pagesjaunes plugin for Claude works from a description of what the user needs. According to its Claude marketplace listing, the user explains the need in the conversation and receives a selection of the most relevant French businesses nearby. The listing names five kinds of business: tradespeople, restaurants, hotels, shops and services. What comes back is described as a selection chosen for relevance to the request.